**The runner's 30-second progress line**

The progress line is status output from the eval scaffold's runner in `/claude-api hillclimb`. It appears every 30 seconds in this form:

```
k/N done ... ~Ns left
```

The first part shows how much of the run against the Claude-powered app has completed, and the last part estimates the seconds remaining. The runner also mirrors the line to `vN/progress.txt` in the round's directory. Questions from the user about a run's status are answered from it in one line.